**`HTTPS_PROXY` and the self-hosted Agent Proxy**

`HTTPS_PROXY` is ignored by two kinds of traffic from the self-hosted Agent Proxy (public beta): the session traffic that it forwards for Claude Code sessions in a self-hosted environment, and OAuth 2.0 token requests. In a network with a corporate egress proxy, the Agent Proxy's machine therefore needs a direct route to the hosts that those requests go to. The Anthropic API is one of those hosts.